**Where are the credentials in this Python program?**

```python
import anthropic

client = anthropic.Anthropic()
message = client.messages.create(
    model="claude-opus-5-6",
    max_tokens=1024,
    messages=[{"role": "user", "content": "Hello, Claude"}],
)
print(next(block.text for block in message.content if block.type == "text"))
```

No credential appears in the code, yet it can reach `claude-opus-5-6` on the Claude API from a Kubernetes pod and print the response's first text block. The token file path and the rule, organization, service account and workspace IDs live in environment variables in the pod spec. This arrangement is Workload Identity Federation (WIF), and the Python SDK picks up those variables when `anthropic.Anthropic()` is constructed with empty parentheses.